**The memory tool: persistent files for Claude**

The memory tool in the Claude API lets Claude keep information from one conversation and retrieve it in another. It works through a directory of files. What Claude writes there survives after a session ends, and Claude can later read it, revise it or remove it.

Memory is a client-side tool. With a client-side tool, Claude asks for an action and the developer's code carries it out. Storage is therefore decided by the developer's implementation, which is called the memory backend. Four SDKs supply helper classes or functions for building that backend: Python, TypeScript, Java and C#.

All operations act on files in a directory named `/memories`. Six commands are supported:

- `view`
- `create`
- `str_replace`
- `insert`
- `delete`
- `rename`

As an illustration, a coding assistant might use `create` to start a file of project conventions in `/memories`, consult it with `view` in a later session, and correct an outdated entry with `str_replace`.

Some content does not belong in these files at all. API keys, passwords, tokens and any other secrets must never be written to memory. Personally identifiable information (PII) is handled differently: it calls for caution, and developers should check data privacy regulations such as GDPR and CCPA before user data is persisted.

Access control is also the developer's job, because the reference implementations include none. A system that serves several users needs a separate memory directory for each user, along with authentication in the tool handlers, which are the code that executes Claude's memory commands.